Text that a Go tool wants cached is returned as a pointer to an `anthropic.BetaTextBlockParam` with an ephemeral `CacheControl`. This applies to handlers given to `toolrunner.NewBetaToolFromJSONSchema(name, description, handler)` for the Claude API's beta tool runner, which exposes no hook to modify the surrounding `tool_result` block. Inside the handler, the return statement looks like this:

```go
return anthropic.BetaToolResultBlockParamContentUnion{
	OfText: &anthropic.BetaTextBlockParam{
		Text:         fmt.Sprintf("Found 3 documents matching: %s", input.Query),
		CacheControl: anthropic.NewBetaCacheControlEphemeralParam(),
	},
}, nil
```

The `nil` is the error value. The text block occupies the `OfText` field of the `anthropic.BetaToolResultBlockParamContentUnion`.